**Measuring whether work gets passed around**

A marketing director wants to know whether her staff keep their Cowork output to themselves or let teammates see it. One manager argues that opening an item to two named colleagues should not count, because nobody created a public link.

The Claude API's Get Artifact Activity endpoint, `GET /v1/organizations/analytics/artifacts`, settles this with the boolean `is_shared` on each response row. It says whether the artifacts in that bucket have ever been shared. A Claude Code or Cowork artifact counts as shared once anyone beyond its creator may open it, whether named members, the whole organization, or anyone with the link. The item opened to two colleagues therefore lands in an `is_shared: true` row.

```bash
curl -G https://api.anthropic.com/v1/organizations/analytics/artifacts \
    -H 'anthropic-version: 2026-10-21' \
    -H "Authorization: Bearer $ANTHROPIC_API_KEY" \
    -d 'date=2026-09-01' \
    -d 'filter[]=product:cowork' \
    -d 'filter[]=is_shared:true'
```